**Moving everyone's remaining Claude Design projects without their problem files**

On Team and Enterprise plans, projects still stuck in standalone Claude Design after "Move everything" can be sent to Claude minus the files that block them, but only as a final measure by an Owner or the Primary Owner. Warn project owners first: they get no prompt or notification, the omission is permanent even for private projects, and they may want to repair files. After those repairs, run "Move what's left" from the Artifacts page's banner or Claude Design menu and wait. Then click "Move without those files" under "Can't move in full yet" in the results.